New hires at a robotics startup get a welcome message that lists their team's permissions in the company's Claude organization. A bot builds it from the Claude Admin API's role-based access control (RBAC) data. Since the bot switched to API version `2026-10-21`, the message shows no roles for any group, and the role labels are blank.

Two fields were replaced in that version:

| Admin API object | No longer returned | Use instead |
|---|---|---|
| RBAC group | `roles` | `role_ids` |
| RBAC role | `name` | `display_name` |

The bot still reads the old fields, which explains both gaps. Its developer changes the group lookup to read `role_ids` and takes each role's label from `display_name`. The `name` change concerns RBAC roles, so a search-and-replace should be limited to the code that handles role objects.